**Q: Where does a question meant only for advanced students go when using `k12-lesson-differentiation`?**

A: It gets its own headed block. The skill treats a tier-only task, such as the Above extension or an Above-only sub-question, as separate content and never as an edit to the shared task text that every tier pulls from the `shared` block of `differentiation.json`. The Above tier is the version for students above proficiency level, and its extension must pass the quality test in the skill's rule R7. Two related requirements apply to the tier documents: scaffolds for the Below tier follow rule R4, and the asset framing rules in `references/output.md` cover every student-facing block.